`KeyError: 'citations'` shows up in the logs of an aquarium care app whenever Claude streams an answer drawn from a fish-keeping guide. The Python handler reads `event["delta"]["citations"]`, copying the plural name used in complete, non-streamed responses.

The app uses the Claude API citations feature, which ties claims to passages in supplied documents. In a stream, each `citations_delta` carries one citation, stored under the singular key `citation` inside `delta`. That object has fields such as `type`, `cited_text` and `document_index`:

```sse
event: content_block_delta
data: {"type": "content_block_delta", "index": 0,
       "delta": {"type": "citations_delta",
                 "citation": {
                     "type": "char_location",
                     "cited_text": "...",
                     "document_index": 0,
                     ...
                 }}}
```

The fix is to read `event["delta"]["citation"]`. Two indexes appear here and mean different things. The event-level `index` names the content block that the citation attaches to, while `document_index` names the cited document.